A data analyst starts long jobs in Claude Code and walks away, only to return to a pop-up raised by one of her MCP tools. She would always say no to that request and wants it refused automatically.

Two Claude Code hook events fire inside MCP tool execution, and a hook script can act on either by exiting with code 2:

* `Elicitation`: exit code 2 declines the request, and no dialog appears.
* `ElicitationResult`: exit code 2 blocks the response, so the action becomes decline.

Since she never wants to see the pop-up, she attaches a command hook that exits 2 to `Elicitation`. A colleague who wants the dialog to appear, but wants a script to reject certain answers, would use `ElicitationResult` instead.